A contributor who wants to expose another crate's type in the public API of the Anthropic SDK for Rust first checks which crate it comes from. Types of `serde`, `serde_json`, `bytes`, `futures-core`, `http` and `http-body` are the ones the public API has. For every other crate, the type has to sit behind a Cargo feature. That limit on the `anthropic` crate is recorded in its repository's CLAUDE.md.